No confirmation email may arrive if any workspace in a Claude Platform on AWS organization has a customer-managed encryption key. Such an organization downloads the document from the **HIPAA compliance** card in the Claude Console once it has accepted. Otherwise Anthropic mails a record to the account setup address, plus one more same-domain address if that was entered before acceptance; a setup address at a public email provider rules out the extra recipient. The document in question is Anthropic's Business Associate Agreement (BAA), which is accepted when enabling HIPAA readiness.